**401 from the Anthropic API in a program that a session started**

A 401 from the Anthropic API can show up in a program started by a Claude Code session on a self-hosted runner behind the self-hosted Agent Proxy. One cause is that the program read its token before the session's token refreshed, so it is still using the earlier one. To fix that cause, have the session start the program again.